An incident commander is planning where an AI investigator should report and which problems it should cover. She needs to decide whether customer tickets count and how responders would talk to it.

Ramp's On-call Assistant, which runs on Claude Code, offers one arrangement. Austin Ray, a Staff Software Engineer at Ramp, said in Anthropic's "Office Hours with Boris Cherny" interview that it runs on every incident assigned to Ramp's engineers. That includes customer support tickets that require an engineer and also system-level incidents, after which Ray added, "We're working on it." Ramp has a Slack channel for every incident, and On-call Assistant comes back into that channel with what Ray called "a really solid root cause analysis." The incident responders then interact with it. At the time of the interview, Ray said Ramp had had it running since late February or March.